**Q: If Claude works out that the front PR is blocking the merge queue, does it kick that PR out on its own?**

No. The fictional example merge-queue reference in Anthropic's On-Call Kit (anthropics/oncall-kit) has Claude propose the eviction and a human carry it out. The row in its correlation table covers depth growing with throughput near zero while the head PR, the one at the front of the queue, fails the same required check repeatedly. That combination usually means a stuck head, described as "one PR masquerading as a systemic stall." The instruction is to "propose evicting the head PR (human acts)," after which depth should drain at the usual rate. The row is marked as seen 3× in the fictional incidents INC-104, INC-116 and INC-126.